Whether the code runs inside a pod decides how many options it has for reaching the Claude API from AWS with Workload Identity Federation (WIF). A Lambda function, EC2 instance, or ECS task has no Kubernetes pod, which rules out projected tokens. An EKS pod may take the Kubernetes projected-token path to save configuration steps, although that is the alternative and not the recommendation. The route that is recommended, and that is open to all four kinds of workload, is the AWS STS `GetWebIdentityToken` API.